**Recipe: log cache behavior on every follow-up turn (Python SDK)**

This recipe prints two facts for a Claude API turn that referenced a previous response: what cache diagnostics found, and how many tokens were read from the prompt cache. Both are needed, because diagnostics compares only the structure of consecutive requests and does not report whether the cache was hit. The field `usage.cache_read_input_tokens` covers that part.

```python
def report(response):
    diagnostics = response.diagnostics
    if diagnostics is None:
        outcome = "no divergence detected"
    elif diagnostics.cache_miss_reason is None:
        outcome = "comparison still pending"
    else:
        outcome = diagnostics.cache_miss_reason.type
    print(outcome, response.usage.cache_read_input_tokens)
```

Call it after a request that enables caching with `cache_control` and passes the `diagnostics` argument. Here `r1` is the first response, requested with the `diagnostics` object and the same model and system prompt:

```python
r2 = client.beta.messages.create(
    model="claude-opus-5-6",
    max_tokens=1024,
    cache_control={"type": "ephemeral"},
    system=SYSTEM,
    messages=[
        {"role": "user", "content": "Summarize section 1."},
        {"role": "assistant", "content": r1.content},
        {"role": "user", "content": "Now summarize section 2."},
    ],
    diagnostics={"previous_message_id": r1.id},
)
report(r2)
```

The function has one branch per outcome. A missing `diagnostics` value means no divergence, a missing `cache_miss_reason` means the comparison was unfinished, and otherwise `.type` holds the reason.

Streaming needs no second version of `report`. Open `with client.beta.messages.stream(...) as stream` using the same arguments, including `diagnostics={"previous_message_id": r1.id}`, iterate over `stream.text_stream`, then set `r2 = stream.get_final_message()` and pass `r2` to `report`.